The short-term API key option on Claude Platform on AWS replaces a long-lived AWS Console key with a time-limited token generated from AWS credentials. It fits when the process that calls the API is separate from the process that holds those credentials. Typical recipients are an LLM gateway, a serverless function, or a tool with bearer-token support and no SigV4 (AWS request signing) support. A process that can generate the token locally already has SigV4 credentials, so SigV4 authentication is usually the simpler choice for it.